Nobody at Hana's engineering consultancy can see a spending cap in Claude Desktop, even though her LLM gateway lists one in its reply to the app's `GET /api/oauth/usage` request. Her reply says `"currency": "eur"` and omits `is_enabled`.

Either mistake hides the cap. The `extra_usage` object holds the amounts of the spend limit, and all five of its fields are required: `is_enabled`, `monthly_limit`, `used_credits`, `utilization`, and `currency`. The value of `is_enabled` must be `true`, and `currency` must be a three-letter code in capitals. If any field is missing or malformed, users don't see the spend limit.

Hana corrects the object:

```json
"extra_usage": {
  "is_enabled": true,
  "monthly_limit": 50000,
  "used_credits": 27140,
  "utilization": 54,
  "currency": "EUR"
}
```

Both `monthly_limit` and `used_credits` are the amounts times 100.